Someone on a Free, Pro, Max, or Ultra plan who wants Claude to use skills, the task-specific directories of instructions, scripts, and resources, first has to allow the code sandbox in which they run. That choice belongs to the individual user on these four plans, and it is made in the Claude apps by opening Settings > Capabilities. The option to switch on appears as Code execution and file creation, or under the alternative name Create and edit files.